Field IDs and values are checked for validity at the final step of filling a fillable PDF with Anthropic's pdf skill. Should error messages be printed, Claude is instructed to fix the affected fields and make another attempt. The check is done by the same script that writes the completed PDF from `field_values.json`, Claude's list of values for each field. In the anthropics/skills GitHub repository that script is `fill_fillable_fields.py`, run from the FORMS.md directory:

```
python scripts/fill_fillable_fields.py <input pdf> <field_values.json> <output pdf>
```